Teams that run Claude Code with OpenTelemetry tracing on gained access to one more feature on November 30, 2026, in version 2.1.333. From that release the feature could be used in traced sessions, and each tool call issued from its code began to receive separate spans in the trace. The feature is Code Mode.